If **Test setup** in the Claude Console fails at the IAM roles while you connect an S3 bucket for Enterprise Frontier Safeguards customer-owned storage (beta), one possible cause sits above the roles. An organization-level policy may deny AWS STS actions to outside principals, in which case AWS rejects Anthropic's attempts to assume the roles and no trust policy overrides that. Such a policy is a resource control policy (RCP), and it needs an exception for Anthropic's AWS account. AWS organizations without an RCP of this kind skip the change.